Linked billing's model support on the Claude API (beta, part of Claude Platform OAuth) covers seven Opus and four Sonnet models.

- Opus: `claude-opus-5-6`, `claude-opus-5-5`, `claude-opus-5`, `claude-opus-4-8`, `claude-opus-4-7`, `claude-opus-4-6`, `claude-opus-4-5-20251101`
- Sonnet: `claude-sonnet-5-6`, `claude-sonnet-5-5`, `claude-sonnet-5`, `claude-sonnet-4-6`

With the feature, an app bills requests to an organization that a customer has linked to it. Certain Fable, Mythos and Haiku models are supported too.